**Q: Every time Claude for Manufacturing gives me the link to our Quality Register, there's a caution tacked on after it. Is that deliberate, and what's actually on that page?**

It is deliberate. The Quality Register is one of the plugin's two internal live dashboards, and the plugin's instructions say that every run reporting its URL follows the link with this text: "Internal: it lists customer names and notification deadlines. Check who you share it with."

The page holds customer names and customer-notification deadlines, which is what the caution refers to. It carries the NCR (the nonconformance write-up) and the 8D by reference only. It never carries the content of a redacted customer pack.